**PHP dev here. I can't find `max_list_cost` or `stop_reason` on my Managed Agents session objects. Are budgets missing from this SDK?**

The fields are there under different spellings. Session budgets in Claude Managed Agents (beta) use three names that change by SDK language: `max_list_cost` (the cap), `list_cost` (spend at public list rates) and `stop_reason` (why a session went idle). In PHP and Java they are `maxListCost`, `listCost` and `stopReason`. In C# and Go they are `MaxListCost`, `ListCost` and `StopReason`. Those two languages also capitalize the remaining fields, giving `Budget`, `Type`, `Amount` and `Currency` in place of `budget`, `type`, `amount` and `currency`. When you translate a Python example into PHP, switch those three names to camelCase.